**Download file content and Get project document content**

Download file content and Get project document content are the two Claude Compliance API endpoints that return what a claude.ai project attachment holds. The first serves entries whose `type` is `project_file`, meaning uploads such as PDFs, images, and spreadsheets. The second serves entries whose `type` is `project_doc`, meaning plain-text documents. An exporter for a Claude Enterprise organization must read `type` on each entry from List project attachments and call the matching endpoint. Retrieval needs the `read:compliance_user_data` scope.